The Claude Code GitHub Action roadmap, ROADMAP.md in anthropics/claude-code-action, closes with guidance for the community. Its maintainers say they welcome feedback on the planned features. Anyone interested in contributing to one of those features is asked to open an issue to discuss implementation details with them. The maintainers also say they are open to suggestions for new features that the roadmap does not list.